Beta tokens, shown on the pages of some research preview MCP tunnels in Claude Enterprise, come without a **Revoke** action. Setup tokens and connect tokens do have one, in their three-dot menu, and an Owner uses it after a leak. When a **Beta token** could be exposed, the Owner rotates it instead. Rotation disconnects the tunnel clients that use the token. The Owner has a second duty in this case, which is to contact the organization's Anthropic account team.